**Q: Is it worth writing a test that checks our tools' sample inputs against their schemas, or is that redundant with what the Claude API does?**

A: Write the test. `input_examples` is the field in a Claude API tool definition that holds sample inputs showing Claude how to call the tool, and validating each entry against the tool's `input_schema` is your job.

The API helps only part of the time. An invalid example usually gets a 400, but not always. One case where the check may not run is a schema that uses `pattern`. If an order ID property is constrained by `pattern` and one of your examples has a malformed ID, the request may go through without an error. A passing API call is therefore not proof that the examples are valid.